**Connecting a Claude Managed Agents agent to Slack, Stripe or Notion**

Giving an agent access to a public SaaS product such as Slack, Stripe, Notion, GitHub, Linear, Salesforce or Asana rarely means a large integration project. For the great majority of public SaaS APIs, a Model Context Protocol server exists already, or about an afternoon of work is enough to wrap the API in one. With that server available, the Claude Managed Agents feature to use is an MCP toolset.